# Troubleshooting telemetry destination calls in the Anthropic Go SDK

**Symptom: `TelemetryDestinations` cannot be found on the client.**
Telemetry destinations are a beta, organization-level resource in the Anthropic Go SDK, and the full path is `client.Beta.Organization.TelemetryDestinations`. Academy, Connectors, ConnectorRequests and ConnectorRequestBlocks sit under the same `client.Beta.Organization` prefix and likewise call endpoints below `/v1/organizations/`.

**Symptom: the compiler rejects the argument list.**
The first argument is always a `context.Context`. `New` follows it with `anthropic.BetaOrganizationTelemetryDestinationNewParams` alone. `Update`, `Test` and `Delete` each place a `destinationID` string between the context and their own params type.

**Symptom: three different operations all show up as POST requests.**
The path tells them apart. POST /v1/organizations/telemetry_destinations is `New`, which creates a destination. POST /v1/organizations/telemetry_destinations/{destination_id} is `Update`, which changes one. POST /v1/organizations/telemetry_destinations/{destination_id}/test is `Test`. Removal uses another verb: `Delete` sends DELETE /v1/organizations/telemetry_destinations/{destination_id}.

**Symptom: a result cannot be assigned to an existing variable.**
`New` and `Update` share the return type `*anthropic.BetaTelemetryDestination`, but `Test` and `Delete` each return a type of their own. Give those results separate variables:

```go
// updateParams: anthropic.BetaOrganizationTelemetryDestinationUpdateParams
// testBody:     anthropic.BetaOrganizationTelemetryDestinationTestParams
// deleteBody:   anthropic.BetaOrganizationTelemetryDestinationDeleteParams
var dest *anthropic.BetaTelemetryDestination
var tested *anthropic.BetaTelemetryDestinationTestResponse
var removed *anthropic.BetaDeletedTelemetryDestination
var err error

dest, err = client.Beta.Organization.TelemetryDestinations.Update(ctx, destinationID, updateParams)
tested, err = client.Beta.Organization.TelemetryDestinations.Test(ctx, destinationID, testBody)
removed, err = client.Beta.Organization.TelemetryDestinations.Delete(ctx, destinationID, deleteBody)
```

Every one of these methods returns an error as its second value, which production code should check after each call.